A platform engineer named Tomasz handles failed API calls by searching the raw response text for keywords. The approach is brittle, and he wants a fixed place to look when his tool fails to register a trust rule for an outside identity provider.

The call is the Claude API's beta Create Federation Rule endpoint, `POST /v1/organizations/federation_rules`, which creates a rule binding an external OIDC identity to a service account. Its endpoint-specific error code is delivered as the value of `error.details.error_code` in the response body. The listed code is `sandbox_egress_restricted`, paired with HTTP status 403.

Tomasz can therefore parse the JSON, step into `error`, then `details`, and compare `error_code` with that string. He should keep a fallback branch as well, since this endpoint, like any method in the Claude API, can also return the general HTTP errors.